To turn one of Anthropic's financial-services templates into a Claude Managed Agent, its skills must be uploaded, its leaf-worker subagents created, and its resolved configuration sent to `POST /v1/agents`. A single command in the `anthropics/financial-services` repository handles all three steps when run from `managed-agent-cookbooks`:

```
../scripts/deploy-managed-agent.sh gl-reconciler
```

Here `gl-reconciler` fills the `<slug>` argument that names the template. For the security tier and handoffs of a given agent, the place to look is the per-agent README, which ships with each template alongside `steering-examples.json`.